**Typical scopes of the Zoom Team Chat API**

The Zoom Team Chat API, the user-level API that is authenticated with User OAuth, has two typical OAuth scopes according to the team-chat skill of the partner-built Zoom plugin in Anthropic's knowledge-work-plugins repository:

```
chat_message:write
chat_channel:read
```

The skill notes that the second one, `chat_channel:read`, is for listing channels. It presents both as typical scopes.